**What key should resume use in a Claude eval runner?**

*My eval runs each case of a Claude app several times. What should the restart logic check after a crash?*

Make resume idempotent at the (case, rep) key, where "rep" is one repetition of a case. Idempotent here means that restarting skips exactly the pairs already written and runs only the rest, however many times you restart.

The failure this prevents is subtle: a duplicate row for the same rep in which the score came from one model call and the transcript came from another. Such a row shows you an exchange that isn't the one that was graded. Checking the (case, rep) pair against what is on disk keeps each row tied to a single call.